**Optional frontmatter fields: license, compatibility, metadata**

`license`, `compatibility` and `metadata` are the optional fields in a Claude skill's YAML frontmatter, per Anthropic's "The Complete Guide to Building Skills for Claude." `license` is used when making a skill open source, commonly MIT or Apache-2.0. `compatibility` takes 1-500 characters indicating environment requirements, such as intended product, required system packages or network access needs. `metadata` accepts any custom key-value pairs, and the guide suggests author, version and mcp-server.

```yaml
metadata:
  author: ProjectHub
  version: 1.0.0
  mcp-server: projecthub
```